**`SSH key type ssh-dss (DSA)` in Claude Desktop**

`SSH key type ssh-dss (DSA)`, or an error about DSA keys, means that your SSH key needs a different encryption method for Claude Desktop. List the keys in your SSH agent:

```bash
ssh-add -l
```

If the output includes your DSA key, add an ECDSA key. If it doesn't, follow the steps under **Details** in the warning or **View details** in the error. Leave the DSA key where it is, in the SSH agent too, because the agent may have your only copy.